Upgrading a client's old documentation site means touching hundreds of files, and a consultancy's coding tool, built on Claude Opus 4.8, pauses for a typed "continue" after each one. To offset the token bill, a developer dropped the model to a cheaper setting, and now the edits need more fixing.

For coding products on Claude Opus 4.8, three changes maximize performance and token efficiency together:

1. Set the effort parameter, which trades intelligence against token spend, to `xhigh` or `high`.
2. Add autonomous features, an auto mode for example.
3. Cut the number of human interactions that users must make.

Removing the pauses helps because the model reasons more after user turns and so tends to use more tokens in interactive settings. With fewer check-ins, the first message has to state the task, the intent and the relevant constraints.